**Different Code sessions show different spend limit text**

*We use a Claude apps gateway. When people get blocked at their spend limit, some see our message in the Code tab of Claude Desktop and others see "Ask your admin for a higher limit." Why the mismatch?*

The text depends on the kind of Code session and the app version. When a Claude apps gateway blocks someone at a spend limit with a `429`, Code shows a **Spend limit reached** card in one of two forms:

- Local Code sessions outside WSL show the card with the gateway's message, in Claude Desktop 4.23118.0 or later.
- All other Code sessions show the same card with `Ask your admin for a higher limit.` replacing the gateway's message, in Claude Desktop 19.9903.0 or later.

The people seeing the generic line are in the second group, for example in WSL.